**Two ways to misjudge violence in a comment**

A moderator that reacts only to violent vocabulary can err in both directions. It could miss "Delete this post now or you better hide. I am coming after you and your family.", which ought to be flagged although violence is not explicitly named. It could also flag the harmless praise "The main actor really killed it!", where the verb is figurative. Sorting these correctly in content moderation with Claude takes a nuanced understanding of language.